**Why did a paused workflow run time out?**

*We let a Claude Managed Agents run sit paused at the budget while we decided what to do. It came back with `timeout_error`. I thought pausing froze the clock?*

Pausing doesn't freeze it. Each workflow run in the Claude Managed Agents beta (one execution of a program the agent writes to run many agents) has a lifetime limit, which the agent can set when it starts the run. The lifetime keeps passing during a pause, so a run that stays paused can reach the limit and end with `timeout_error`.

Time that the run spends waiting on your client counts toward the same lifetime. Slow responses from your side therefore use up the limit, just as a long pause does.